**Code review flagged my Go handler because it checks the Claude API error's message text. What should I compare?**

Compare fields on the SDK's error value. Anthropic's Go SDK defines a single error type, `*anthropic.Error`, and `errors.As(err, &apierr)` fills a variable of that type for every error response. From there, `apierr.StatusCode` holds the HTTP status, and `apierr.ErrorCode()` returns the error code, an optional value that names one specific cause. Every code has a constant:

```go
var apierr *anthropic.Error
if errors.As(err, &apierr) {
	if apierr.ErrorCode() == anthropic.ErrorCodeEnforcedSpendLimitReached {
		// monthly spend cap reached
	} else if apierr.StatusCode == http.StatusTooManyRequests {
		// any other 429
	}
}
```

The Messages API adds that code to a spend-cap 429, while Claude Managed Agents does not. When the code is missing or unfamiliar, handle the error by its status or type.